Two questions decide how to describe a fixed-choice field in a Model Context Protocol (MCP) `elicitation/create` form, which asks the user for non-sensitive information in the client. Does the user choose one value or several, and does each option need its own display label? In schema version 2026-07-28 the answers map as follows:

- One value, labeled options: `TitledSingleSelectEnumSchema`
- One value, no labels: `UntitledSingleSelectEnumSchema`
- Several values, labeled options: `TitledMultiSelectEnumSchema`
- Several values, no labels: `UntitledMultiSelectEnumSchema`